**Testing timer-based work in a Claude Code mod without waiting**

When a Claude Code mod runs work on a timer, its test needs control over time so it can jump ahead instead of sitting through real seconds. The `claude-code/testing` kit provides a clock that only the test can move, that reads `0` at first, and that serves all of the mod's `$.clock` calls. Passing `{ now: 5000 }` as a second argument starts it at 5000 milliseconds instead. The call that creates it is `mock.clock`, given the test's `on` function.

```typescript
const clock = mock.clock(on)
```